# How to Lay Out a Backend for Zoom Cobrowse

A Zoom Cobrowse integration has a customer role (`role_type=1`) and an agent role (`role_type=2`), and its server issues credentials for both. The Zoom plugin in Anthropic's knowledge-work-plugins repository includes a Cobrowse SDK guide, "Two Roles Pattern," that recommends splitting this work across four endpoints:

```
POST /api/customer/start
POST /api/agent/connect
POST /api/session/revoke
GET /api/session/list
```

1. **Build `POST /api/customer/start`.** This call creates the session, the customer token and the PIN.
2. **Build `POST /api/agent/connect`.** Here the backend validates the PIN and issues the agent token.
3. **Add `POST /api/session/revoke`.** Calling it ends the session.
4. **Add `GET /api/session/list`.** The guide lists its purpose as operational visibility.

The first two endpoints line up with the order in which, according to the guide, most real implementations create their objects. The server-side customer session record comes first and the customer token second, and the start endpoint covers both. The agent token comes third, from the connect endpoint.

Two pieces of advice govern the tokens themselves. Issue a separate JWT (JSON Web Token) for each role, so that the customer and the agent never use the same one. Keep token generation on the server as well. The recommended split fits this advice, since one backend route produces the `role_type=1` token and a different route produces the `role_type=2` token.